**Too many helpers running at the same moment**

On an aging workstation, Tomasz asks Claude Code to audit a large monorepo. Claude hands the work to dozens of subagents, the helpers it spawns with the Agent tool, and Tomasz wants fewer of them active together. Writing "use only a few helpers" in each prompt has become tedious.

`CLAUDE_CODE_MAX_CONCURRENT_SUBAGENTS` sets how many subagents can be running in one Claude Code session before the Agent tool refuses to spawn another. The default on your machine is 64, or 32 with 4 GB of memory or less. Before v2.1.349, the default could be as low as 20.

```bash
export CLAUDE_CODE_MAX_CONCURRENT_SUBAGENTS="8"
claude
```

The value must be a positive whole number in plain digits. Claude Code ignores anything else, such as `0` or `eight`. The variable requires Claude Code v2.1.217 or later.